Claude is joining the dispatchers' Slack channel at a home appliance repair service, but the request names a model the company isn't offered. The reply has status `400`, code `slack_channel_set_up_settings_refused`, and this message:

```text
settings.model: must be a model the organization is offered
```

The Claude Tag API, in beta and open only to Claude Enterprise organizations, returns this code when it refuses a setting while setting up a new channel. Messages follow the form `settings.{setting}: {reason}`, so the text names the setting at fault and the reason. The channel stays set up with nothing stored, which means the other settings in the request weren't saved either. After correcting the model, the developer can change the channel's settings, using the ID in `error.details.slack_channel_id`, or send the setup request again.